**Our MCP server never introspects tokens. Can I skip the second client?**

*A teammate insists that every Keycloak realm for self-hosted Claude Managed Agents needs two.*

You can skip it. The introspection client is conditional: the realm needs it only when the MCP server introspects tokens. Without that, the client that represents the deployment is the one you add.

Should the server start introspecting later, create a second client with **Client authentication** on and **Standard Token Exchange** off. Each of the MCP server's client scopes then also needs another **Audience** mapper, with the new client in **Included Client Audience**. One behavior to know: after you disable an agent's user, a token that was already issued can work for 5 more minutes, unless the MCP server introspects it each time.